A team behind a legal-contract summarizer is moving from an older Claude model to a current one and wants a lower bill at the same quality. They have an eval and are about to start testing model and effort combinations on the Claude API, with no idea where to concentrate their limited runs.

Before the model × effort grid (model tiers as rows, effort levels as columns) spends anything, they should run a round-0 diagnostic. It reads three signals about the workload: output-token share, turns per task, and effort sensitivity, meaning how the workload responds to a change of effort. Together these suggest whether the cheapest acceptable configuration sits near the top tiers at low effort or among the bottom tiers, which tells the team where repeated eval runs are worth paying for.